**A conversation about a log anomaly classifier's eval**

Two engineers are reviewing the eval of an app that sends server logs to the Claude API and asks whether they contain an anomaly.

**Rina:** Most of our logs are healthy, so "no anomaly" is often the gold label. The grader returns `none` unless it finds an anomaly named in the response.

**Tom:** What does it return for an empty string?

**Rina:** Also `none`.

**Tom:** Then imagine the runner errors on every single log. It would score exactly like a system that read each log carefully and found nothing. When "none" is a valid answer, as in detection, classification and retrieval evals, the grader has to separate an asserted negative from a missing answer. A model that says "no anomaly found" has answered. An empty, crashed, truncated or unparseable response has not.

**Rina:** I could score the missing ones as 0.

**Tom:** That contaminates the headline in the other direction. Silent passes and silent zeros both mix non-model failures in with real answers. We should look at how the runner treats timeouts, API or rate-limit errors that survive the retries, unparseable output, responses cut off at `max_tokens`, tools that threw, and the grader itself failing.

**Rina:** Suppose the model declines to analyze a log. Is that one more error?

**Tom:** No, a refusal is a graded outcome. Record it as its own metric, so that a zero from refusing is never summed with a zero from lacking the capability.